# Troubleshooting: Claude Tag declines or pauses work in a Slack channel

**Applies to:** Claude Tag, Claude in Slack channels, on Team and Enterprise plans.

**Symptom:** someone tags Claude, and the reply in the thread says the work won't go ahead for now.

**First, read the reply.** Two different limits can be responsible.

- *Spend limit.* Claude Tag declines work that would cross a spend limit and tells the requester in the thread. The requester can ask an Owner to raise the limit or add to the usage balance.
- *Throughput limit.* This separate limit pauses work, and the reply names a short wait. Raising the spend limit doesn't clear it.

**Next, find which spend limit was reached.** Look on the Usage page; the Claude Tag settings page doesn't hold the limits. The Usage page shows the organization-wide limit for the month, the default limit for channels that lack their own, and a row for each channel with spend against its own limit or the default.

A channel's spend counts against the organization-wide limit and its own limit simultaneously, and reaching either one stops new work there. A channel with room left in its row can therefore still be blocked by the organization-wide limit. A row reading `No spend limit` has no usage bar, because only the organization-wide limit governs that channel. Group DMs count the same way, each under the default limit for channels.

**If the numbers look wrong:** limits are enforced at list price, and negotiated discounts apply on the invoice. Promotional-credit usage appears as $0.00 on the Usage page, so read the List price column on the Analytics page. Limits reset each month.